**An overlooked note or a wrong number: which model, which fix**

Two symptoms in a Claude API application point to two different models. In the first, a decision or handoff note placed after tool results seems to have no effect; beginning the note with an introductory line addresses this, and the model that might skip such a note is Claude Opus 5.6. In the second, a reply limited to a number comes back miscalculated; moving the instruction ahead of the question within the user message addresses this, and the model concerned is Claude Sonnet 5.6.